**I'd like to show different warnings for the two over-limit kinds in my Agent SDK UI. What separates `hard_limit` from `compaction_window`?**

Both are values of `over_limit.kind` in `SDKContextUsage`, the TypeScript Agent SDK's structured `/context` report, and both describe the window that the session has exceeded.

With `hard_limit`, the window is what Claude Code believes to be the model's own limit, beyond which the API refuses requests. With `compaction_window`, the window comes from compaction policy, and it may or may not be the same as the model's limit.

Word your warnings with some care, because `kind` records how Claude Code resolved the window. It is not a statement about whether the API will accept the next request.